Midway through packing a wedding photographer's gallery into print files, the external job stops to ask which paper finish to use. The developer hoped the agent would answer, but the call ended with an error.

In Claude Managed Agents (beta, header `managed-agents-2026-04-01`), this job is an MCP Task: a long-running call on an MCP server, available in sessions with async tools. A session can't give input to an MCP Task. When a task asks for input, Anthropic's server closes the call with an error result and sends the MCP server a request to cancel. The same cancel request goes out when Anthropic's server ends the script that made the call, such as at an interrupt.

A cancel request is no guarantee, and the work might still complete on the MCP server. The developer should design the tool so choices like paper finish are settled before the job starts.